# Four mistaken beliefs about reasoning with Claude models

**"A detailed plan always beats a short instruction."** With current Claude models (Claude 4.6 and later, plus Claude Haiku 4.5), the reverse is often true. A broad request such as "think thoroughly" often yields better reasoning than a step-by-step plan written by hand, since Claude's reasoning frequently exceeds what a human would lay out.

**"The word 'think' behaves the same on every model."** Claude Opus 4.5 is an exception. When thinking is off, that model is particularly sensitive to "think" and its variants. Try "consider," "evaluate," or "reason through" in its prompts.

**"Manual thinking budgets stopped working on Claude 4.6."** They did not. Extended thinking, `thinking: {type: "enabled", budget_tokens: N}`, is still accepted by the Claude API for Claude Opus 4.6, Claude Sonnet 4.6 and Claude Mythos Preview. It is deprecated on the Claude 4.6 models, which is a reason to consider adaptive thinking (`thinking: {type: "adaptive"}`), where Claude determines how much to think. The 400 error for `budget_tokens` begins with Claude 4.7.

**"A long task has to fit in one context window."** Claude's latest models handle long-horizon work with strong state tracking. They stay oriented by advancing steadily on a few things at a time instead of attempting everything at once. The strength is most visible across several context windows or task iterations: Claude works on the task, saves its state, and resumes in a fresh window.